# Code Review: Porting a User Profile Lookup to Claude Platform on AWS

A teammate submitted this shell command to read a user profile (a record of an entity that the platform serves) on Claude Platform on AWS:

```bash
curl https://aws-external-anthropic.$AWS_REGION.api.aws/v1/user_profiles/user_12345 \
    -H 'anthropic-version: 2026-10-21' \
    -H "Authorization: Bearer $ANTHROPIC_API_KEY"
```

**Comment 1: the path value.** The Get User Profile endpoint takes a single path parameter, the string `user_profile_id`, and profile IDs have the form `uprof_...`. The value `user_12345` doesn't have that prefix. Please pass the profile's `id` through a variable such as `USER_PROFILE_ID`.

**Comment 2: authentication.** The bearer API key was carried over from the request to `api.anthropic.com`. On Claude Platform on AWS, the lookup uses SigV4 signing. That means curl's `--aws-sigv4` option with `aws:amz:$AWS_REGION:aws-external-anthropic`, the access key and secret key in `--user`, and the session token in the `x-amz-security-token` header.

**Comment 3: headers.** The endpoint lists two optional string headers, `anthropic-version` and `anthropic-workspace-id`. The version header here is fine. The AWS form of the request also sends the workspace header, filled from `ANTHROPIC_AWS_WORKSPACE_ID`, so please add it.

**Approved as is:** the host, which correctly places `$AWS_REGION` between `aws-external-anthropic` and `api.aws`.

The revised command:

```bash
curl https://aws-external-anthropic.$AWS_REGION.api.aws/v1/user_profiles/$USER_PROFILE_ID \
    -H 'anthropic-version: 2026-10-21' \
    --aws-sigv4 "aws:amz:$AWS_REGION:aws-external-anthropic" \
    --user "$AWS_ACCESS_KEY_ID:$AWS_SECRET_ACCESS_KEY" \
    -H "x-amz-security-token: $AWS_SESSION_TOKEN" \
    -H "anthropic-workspace-id: $ANTHROPIC_AWS_WORKSPACE_ID"
```

The region appears twice, once in the host and once in the signing string, and both come from the same variable. The response to expect is a `UserProfile` object for the requested ID.